A pilot project at an architecture studio has ended, and its dedicated Claude Enterprise organization was deleted on Monday. Since Tuesday, the script that collected security sign-off changes with that organization's key has failed, and the developer fears the records are erased.

The key stopped working, but the records remain. In the Compliance API, sign-offs on the Security posture page are attestations, and the Activity Feed records an activity when someone makes, changes, or clears one. Deleting an organization does not remove these attestation activities from the feed, which retains activities for 6 years. The organization's own keys, however, stop working when it is deleted.

Reading the activities takes a key that covers the organization and holds `read:compliance_activities` or `read:org_audit`, and the deleted organization's key can no longer serve. The retained activities include the attesters' user IDs and email addresses, which are personal data.